Whatever instructions and scripts a skill contains will run inside your conversation once Claude uses it, so the contents deserve a reading first. In claude.ai or the Claude desktop app, that means opening the skill and going through its `SKILL.md` instruction file and the rest of its files before use. For two kinds of skill, Anthropic has performed no review: skills that another person shares with you, and skills that you upload yourself.